How does a call from the agent find the right function on a self-hosted sandbox worker? In Claude Managed Agents (beta), a custom tool is declared on the agent and implemented in your code, and the two are tied together by a shared identifier. If the worker registers a Python function called `get_order_status`, the agent's `tools` needs this entry, with the same string in `name`:

```json
{
  "type": "custom",
  "name": "get_order_status",
  "description": "Look up an order in the internal fulfillment system by order ID.",
  "input_schema": {
    "type": "object",
    "properties": {
      "order_id": { "type": "string", "description": "The order ID" }
    },
    "required": ["order_id"]
  }
}
```